Anthropic's case study on Syracuse University reported how heavily the campus used Claude after every student, faculty member and staff member received a license. Among licensed users, the weekly active usage rate was 80-90%, and most conversations included file uploads rather than text-only prompts. From October through April, student peak daily active users rose 394% and staff rose 214%. Use also reached the top of the institution, with 123 of 139 university leadership team members actively working with Claude.